An engineer at an architecture firm has been sending Claude one large floor plan at a time, each about 6000 pixels wide. Now a project lead asks for a feature that compares the old and revised plans side by side in one request, and the engineer assumes the same files will do.

They will not fit the limits. The Claude Academy course on Claude with Google Cloud's Vertex AI gives two different dimension caps. When a request sends one image, its height and width can each be up to 8000px. When a request sends multiple images, the maximum height or width drops to 2000px. A 6000px plan is acceptable alone but too large as part of a pair. For the comparison feature, the engineer should resize both plans so that neither side exceeds 2000px before encoding them and adding them to the message.